**128,000 output tokens: a limit to apply for Claude Sonnet 5.6**

The number 128,000 is an output token ceiling that matters when switching to `claude-sonnet-5-6`. Teams leaving Claude Haiku 5.5, Sonnet 4.6, Sonnet 5, or Sonnet 5.5 have it on their migration checklist, while those leaving Claude Sonnet 4.5, Sonnet 4, or Haiku 4.5 don't have that step. The checklist item concerns one kind of traffic, namely batch requests, which need to stay within that many output tokens on Claude Sonnet 5.6.